Runway gives its enterprise customers the privacy standards they expect, including no training on their data, zero data retention and GDPR compliance. Anthropic's case study on Runway, whose Runway Agent and Runway Ads products use Claude as their reasoning layer, ties these commitments to the fact that brands make some of their most sensitive assets in Runway.